After an acquisition, Marisol, an IT administrator at a Claude Enterprise company, has about two hundred skill bundles to load. Her draft script sends every upload at once, while a colleague's job edits and removes older bundles at the same hour.

Create Plugin (`POST /v1/organizations/plugins`) in the Claude Plugins API is the right endpoint, with two constraints for her script. The credential must be an Admin API key with the `write:plugins` scope. The rate limit is 60 requests per minute per organization, and that allowance is shared by all Plugins API requests that create, change, or delete something. Her uploads and her colleague's edits and deletions therefore draw on the same 60, so the two jobs need pacing as a pair. The Plugins API is limited to Claude Enterprise organizations and is unavailable to Claude Console organizations or those with HIPAA readiness enabled.